`display` is the field inside the Claude Messages API's `thinking` parameter that determines what text streamed thinking deltas carry. Giving it the value `"summarized"` returns a summary of Claude's reasoning, which many models leave out unless asked. With the Anthropic Python SDK, the field sits beside the thinking type:

```python
with client.messages.stream(
    model="claude-opus-5-6",
    max_tokens=20000,
    thinking={"type": "adaptive", "display": "summarized"},
    messages=[{"role": "user", "content": "Plan a no-downtime move of a 2 TB orders table."}],
) as stream:
    message = stream.get_final_message()
```

On Claude 4.7 and later models and on Claude Mythos Preview, the default is `"omitted"`, meaning no text.